# Design note: the token endpoint of a Claude connector

**Scope.** This note covers the `/token` endpoint of an authorization server whose remote MCP server people connect to Claude with OAuth.

**Traffic to expect.** The endpoint isn't called just once at sign-in. It handles Claude's initial code exchange and then every refresh that follows. Refreshes come from two triggers: Claude refreshes reactively when it gets a `401` response, and proactively up to five minutes ahead of the stored expiry.

**Request parsing.** Configure body parsing per endpoint, because the two requests Claude sends use different formats:

| Endpoint | Purpose | Content type |
| - | - | - |
| `/token` | Code exchange and refresh | `application/x-www-form-urlencoded` |
| `/register` | Dynamic client registration | `application/json` (RFC 7591 section 3.1) |

A parser that works for registration can't be assumed to work for token requests, or the reverse.

**Latency target.** Claude allows the token endpoint 10 seconds, or 30 seconds for refresh requests. The design target should sit well below those limits. Response times of several seconds already show up for users as intermittent connection failures.

**Slow dependencies.** Where issuing a token involves slow downstream calls, the endpoint should send its HTTP response headers and body without buffering them behind that upstream work.

**Infrastructure in front.** Fast application code doesn't help if another layer delays delivery. Confirm that no reverse proxy, API gateway, or web application firewall (WAF) in front of the endpoint is holding the response.